**Our summarization job died with a 400 overnight, and the body still sends `temperature`. Related?**

*It runs on Claude API version `2026-10-21`. We set a low `temperature` to keep the summaries sober. What do I change?*

Yes, that field explains the error. API version `2026-10-21` removed three request parameters: `temperature`, `top_p` and `top_k`. A request under that version that contains any of them returns a 400 error. Delete `temperature` from the request body, and check that `top_p` and `top_k` aren't being sent either.

To keep the sober style, move that intent into the prompt, since prompting is Anthropic's recommended way to guide model behavior in place of these parameters. For a summarizer, you might write: "Summarize in a neutral, factual tone and add nothing that the text doesn't say."